**Moving a paused turn to a new thread**

Starting a new message thread doesn't lift the limit on which fields can change when resuming a turn. It also calls for more than a continue request sends: `system`, `tools`, the earlier turns, the complete blocks, the same resumption token and the same beta headers. Resuming without `thread` takes that same full set. This situation comes up in the Claude API's Resumable Messages beta when a continue request returns an `error_code` beginning with `thread_`, which is handled by the thread error table.